**Continue requests that fail with an uncoded 400**

A continue request in message threads (Claude Messages API beta, header `message-threads-2026-08-12`) sends new messages with this field:

```json
"thread": {"type": "continue", "previous_message_id": "<previous response id>"}
```

If `previous_message_id` is missing, the API answers 400 and includes no `error_code`. The same uncoded 400 comes back when the request includes `system` or `tools`, even set to `null`. These are examples of thread 400s without a code, so a handler shouldn't assume the field is always present.